In the middle of a long terminal session on a theater ticketing assistant, an engineer wants one Claude API call to run under her browser login. The shell still holds old exported credentials, and she would rather not disturb the session or open a new window.

Exported `ANTHROPIC_API_KEY` and `ANTHROPIC_AUTH_TOKEN` values override the profile that `ant auth login` saved, so the `ant` CLI needs both removed. `env -u` strips them for one command and leaves the shell as it was:

```sh
env -u ANTHROPIC_API_KEY -u ANTHROPIC_AUTH_TOKEN ant models list
```

Both flags belong there, because either variable alone overrides the profile. Assigning `ANTHROPIC_API_KEY=""` is no substitute, since the empty value keeps its precedence slot and authenticates with an empty key. From `ant` 2.17.0, a profile passed with `--profile` is not overridden by these variables.